**Redirecting, labeling and annotating an organization webhook**

Pointing a Claude API organization webhook endpoint at a new destination takes an HTTPS address, which cannot be empty, sent as `url`. A brief label goes in `name`, and notes go in `description`.

```json
{
  "url": "https://example.com/webhooks",
  "name": "ops-alerts",
  "description": "Receives external key events"
}
```

Each of the three may be omitted from the Update Organization Webhook Endpoint body. The call is in beta, needs `anthropic-beta: webhooks-2026-10-07` plus Anthropic's activation for the organization, and does not serve organizations with HIPAA readiness enabled.